Health checks and shutdown each get a short block in the production Zoom webhook server: `GET /health` answers with `status: 'ok'` and an ISO timestamp, and a `SIGTERM` signal ends the process with exit code 0. Three event types have handlers, reached through an async `switch`: `meeting.started`, `meeting.ended` and `recording.completed`. Anything else produces an "Unhandled event" log line. All of this is in `webhook-server.md`, an example from the Zoom plugin in anthropics/knowledge-work-plugins.

```javascript
// Health check
app.get('/health', (req, res) => {
  res.status(200).json({ status: 'ok', timestamp: new Date().toISOString() });
});

// Graceful shutdown
process.on('SIGTERM', () => {
  console.log('SIGTERM received, shutting down gracefully');
  process.exit(0);
});
```